**Five system blocks that never change, then one block with the current time and the user's question. I marked that final block so the Claude cache would cover everything. Smart?**

That's a common prompt caching mistake. The timestamp gives block 6 a different prefix hash on every request. The lookback then checks blocks 5 through 1, but no entry was ever written there, because writes happen only at breakpoints. You pay for a new cache write each time and never get a read. Move `cache_control` to block 5, the last unchanging block (Python):

```python
system = [{"type": "text", "text": t} for t in static_texts]  # blocks 1-5
system[-1]["cache_control"] = {"type": "ephemeral"}

messages = [{"role": "user", "content": f"{timestamp}\n{question}"}]  # block 6
```

Subsequent requests then read the cached prefix.